**Case notes: how the prover reads four kinds of rule**

`openshell-prover` is NVIDIA OpenShell's solver for deciding whether one policy allows anything another does not. The openshell-policy reference in anthropics/claude-quickstarts relies on it to hold Claude Managed Agents sandboxes inside a signed ceiling, which OpenShell calls a boundary policy. Its architecture document records four cases on OpenShell 0.1.2 where the prover's reading needed attention.

*Case 1: two port fields.* A rule that the gateway sends has both `port` and `ports`. To the prover this is a rule without an unambiguous port, and it answers `unsupported` for every candidate policy, so each proposal would wait for a person. Handling: `agentpolicy` emits one form and rejects a rule where the fields conflict.

*Case 2: no binaries listed.* The prover reads an empty list as no program, which fits inside any ceiling. `openshell policy update` describes the identical rule as "any binary". A live sandbox sided with the prover and matched no program, but that outcome depends on `require_binary_identity`. Handling: `Enforced` answers `unsupported` unless the boundary contains the rule as well.

*Case 3: descendants of a listed binary.* Enforcement lets a process use a rule if it or an ancestor is listed, even with `require_binary_identity:true`. Under a rule naming only `/usr/bin/bash`, curl got through as bash's child or grandchild. It was denied when started directly, under `sh` alone, or once bash had `exec`ed it, as happens with `bash -c 'curl ...'` and a lone command. The agent's shell can thus use the `claude_managed_agents` routes, as `ant` does. Proofs still hold, as candidate and boundary are read alike.

*Case 4: `credential_binding`.* Whether the prover models it is still unchecked, so a rule setting it counts as unproved.